After a day of testing her Kotlin chatbot, Sofia opens her process list and finds several copies of the tool server still running. Her workaround has been to kill them by hand each evening.

The Kotlin client in the Model Context Protocol (MCP) "Build an MCP client" tutorial puts this cleanup in code. Its `MCPClient` class implements `AutoCloseable`, and `close()` releases three things in order:

```kotlin
override fun close() {
    runBlocking {
        mcp.close()
    }
    serverProcess?.destroy()
    anthropic.close()
}
```

First, `mcp.close()` closes the MCP Kotlin SDK client inside `runBlocking`. Next, `serverProcess?.destroy()` stops the server process that the client launched; the field is a nullable `Process?` that starts as `null` and is set when the client starts a server. Last, `anthropic.close()` closes the Anthropic Java SDK client used for calling Claude. The `destroy()` call is the step Sofia was doing manually.